Frameworks and gateways that adapt requests according to the model ID need a check during a migration to Claude Opus 5.6. Confirm that the release in use recognizes `claude-opus-5-6`. A release that doesn't recognize it might reject the ID outright, or it might send settings that Claude Opus 5.6 rejects.